**Q: Where does nf-core/atacseq put the library complexity and TSS enrichment plots?**

Both sit under `deeptools/` in the results folder, as laid out in the bio-research plugin's reference for nf-core/atacseq 2.1.2. Library complexity is shown in `deeptools/plotFingerprint/`, and TSS enrichment is shown in `deeptools/plotProfile/`. The results folder also includes a `multiqc/` folder at the same level as `deeptools/`.

Each of the two `deeptools/` folders relates to the reference's quality advice. TSS enrichment is one of its five rated quality metrics, with a value above 6 counted as good. `plotFingerprint/` is where it says to check library complexity when FRiP, another of those metrics, is low.